**Reporting only the failed click isn't enough**

Suppose a turn asks for `left_click` on `ref_3`, then `type`, then `key`, and the reference proves stale. An application that returns just the click's error leaves two calls unanswered, and the Claude API rejects that conversation with `invalid_request_error`. All member calls of the browser use tool (`browser_toolset_20260801`) need a `tool_result`, whether or not they ran. For the typing and the keypress, set `is_error: true` and use the text `Not executed: an earlier action in this turn failed.`